Every month, a deploy script for a backcountry-survival guide app bumps the dates in its config to look current. After one bump, all Claude Fable 5.2 calls that name a backup model start returning 400.

The script rewrote a beta identifier that only has two valid values. Refusal fallbacks on the Claude API, which re-run a declined request on another model, need an `anthropic-beta` header that matches the form of the `fallbacks` parameter:

| Form | Accepted header value |
| --- | --- |
| Array, `[{"model": "claude-opus-4-8"}]` | `server-side-fallback-2026-06-01` or `server-side-fallback-2026-07-01` |
| Scalar, `"default"` | `server-side-fallback-2026-07-01` only |

Any other `server-side-fallback-*` value returns a 400. Pinning the July value covers both forms:

```bash
-H "anthropic-beta: server-side-fallback-2026-07-01"
```

The header won't help on the Batches API, which rejects `fallbacks`, or on Amazon Bedrock, Vertex AI and Microsoft Foundry, where it is unavailable.